Camera mode, the Zoom Apps Layers API mode for virtual camera overlays, has a race condition that the Zoom plugin's zoom-apps-sdk skill flags as a gotcha. The mode uses CEF, and CEF takes time to initialize. If an app calls `drawImage` or `drawWebView` before that has happened, the call may fail. The skill's remedy is to implement retries with exponential backoff, meaning each retry waits longer than the one before it.